**Whose access does a recurring job use?**

A finance controller takes over a Slack channel where Claude Tag runs several recurring jobs that different teammates set up. To understand what those jobs can reach, she starts listing each creator's individual permissions.

That list is the wrong measure. Claude Tag routines, the standing work set up in a channel, run with the channel's credentials. The channel's listing of scheduled jobs and watches is therefore also the permission picture: every routine on it operates with the credentials of that channel.

She gets the listing by asking in the channel, which anyone there can do:

```text
@Claude what triggers do you have set up in this channel?
```

Claude replies with the scheduled jobs and watches. If one of them should no longer run with the channel's credentials, she or any other channel member can ask Claude to disable it.